**Worked Example: Invoices and Approvals with Mitratech Legal**

Suppose a TeamConnect user has added Mitratech Legal, the Claude marketplace plugin for Mitratech TeamConnect, and wants to catch up on billing and approvals. The user has signed in with their own TeamConnect account. The plugin's listing states that, as a result, Claude sees and changes only what that user's TeamConnect permissions allow.

*First request: "What is waiting for my approval?"* Listing the approval requests that are waiting on the user is one of the capabilities the listing names. The plugin has two tools for approval requests, `list_approval_requests` and `get_approval_request`.

*Second request: "Review this invoice line by line."* According to the listing, Claude can review invoices together with their line items. The invoice tools are `get_invoice_line_items` and `invoice_review_bundle`.

*Third request: "What rates and hours do the timekeepers show?"* Looking up timekeeper rates and hours is also a listed capability, and the tool set includes `get_timekeeper_rates`.

*Fourth request: "Summarize the matter and find the contact."* For background, the user can ask Claude to find and summarize matters, contacts and other TeamConnect records, which the listing also covers.

Across all four requests, the same boundary holds. The approval requests, invoices, rates, matters and contacts that Claude can reach are the ones the signed-in account is permitted to see in TeamConnect.